**Decision guide: should this metric have an alert, and of which kind?**

This guide follows the alerting advice in the metrics-review skill, part of Anthropic's product-management plugin in the anthropics/knowledge-work-plugins repository. The skill reserves alerts for metrics that require immediate attention.

**Can anyone act on it?** If the team could do nothing in response, the skill says not to alert on that metric. Every alert should be actionable.

**What kind of movement would be a problem?**

- When the danger is crossing a critical line in either direction, use a *threshold alert*. The skill's examples are error rate > 1% and conversion < 5%.
- When the danger is a sustained decline across multiple days or weeks, use a *trend alert*.
- When the danger is a significant departure from the metric's expected range, use an *anomaly alert*.

**Who responds, and how urgently?** Each alert needs a defined owner who responds when it fires. It also needs a fitting severity level, because, in the skill's words, "Not everything is P0."

**Is it firing too often?** Alerts should be reviewed and tuned regularly. A stream of false positives leads people to ignore all alerts. The skill makes a related point about reviews: not every movement matters, small fluctuations are noise, and attention should go to meaningful changes.

**Why did the metric move?** Here the skill urges care with attribution. Correlation is not causation, so an explanation of the movement should acknowledge uncertainty about its cause.